**`claude -p` says my `--permission-prompt-tool` tool isn't found. How do I debug it?**

Start by checking whether Claude Code connects to the MCP server at all. Rerun the same `claude -p` command with two flags added:

```text
--output-format stream-json --verbose
```

In the output, find the line with `"subtype":"init"` and look at its `mcp_servers` field. The server that provides your permission tool should be listed as `connected`. If it isn't, the connection is what needs fixing.

Next, confirm the name. The value passed to `--permission-prompt-tool` must match the `mcp__<server>__<tool>` name that the server exposes, such as `mcp__permissions__approve`. A name that no connected server exposes triggers the same "not found" error as a server that never connected.